A home-made script that graphs Claude spending for a yoga-studio scheduling product broke when its author left, and the remaining developers would rather retire it than repair it. They still need charts, alerts and some way to analyze trends.

Ready-to-use integrations from observability platforms cover this without custom code. Seven partners offer one for monitoring Claude API usage and cost:

- CloudZero
- Datadog
- Grafana Cloud
- Harness
- Honeycomb
- Tempo
- Vantage

These integrations provide dashboards, alerting and analytics. If the studio's developers already work in one of the seven, that integration is a natural place to begin. Writing their own code remains possible through the Usage and Cost Analytics API (beta), the API recommended for new integrations over the legacy Usage and Cost API.